Which version of an Agent Skill is newest? In the Claude Skills API without the `skills-2025-10-02` beta header, `GET /v1/skills/{skill_id}/versions/latest` answers that in a single call. The Skill also carries a pointer whose value is a version ID like `"skver_01AbCdEfGhIjKlMnOpQrStUv"`, and that field is named `latest_version_id`. Code that still sends the beta header reads `latest_version` instead and receives an epoch-microsecond string such as `"1759178010641129"`.